A freelance developer has finished a contract and wants his machine to forget that one client's project, without wiping what Claude Code remembers about his other work. Hunting through `~/.claude/` by hand feels risky.

`claude purge` is the Claude Code command for this. It deletes the state held for a single project:

```bash
claude purge ~/work/my-repo
```

Replace the path with the project's own. Four kinds of data go:

- transcripts and auto memory under `~/.claude/projects/`
- per-session entries in `tasks/`, `debug/`, and `file-history/`
- the lines in `history.jsonl` for prompts typed in that project
- the project's entry in `~/.claude.json`, which holds trust, history, and MCP servers

Because the prompt history file is filtered, his prompts from other projects stay. The command shows its full plan and asks for confirmation before removing anything.